`"onFailure": "block"` is the setting that a hook needs if it must refuse a tool call when it errors in Claude Code's Code Mode. Version 2.1.329 changed Code Mode so that a PreToolUse hook that errors no longer refuses a script's tool call, which matches how hooks behave outside Code Mode. The setting goes on a command, HTTP or MCP tool hook:

```json
"onFailure": "block"
```